**How to call Claude from an app that uses Apple's Foundation Models framework**

Anthropic's Swift package, announced on June 8, 2026, connects Claude to Foundation Models, the Apple framework that gives Swift code native access to models. The setup that Anthropic described comes down to three actions, preceded by a platform check.

**Before starting: check the target platform.** Claude support works through the framework on iOS 27, iPadOS 27, macOS 27, visionOS 27 and watchOS 27.

1. **Add the package.** Bring Anthropic's Swift package into the project.
2. **Authenticate.** Sign in with an Anthropic API key.
3. **Pass typed outputs to Claude.** Take the results of the on-device pass, meaning the step that Apple's on-device model has already run, and pass them into a Claude request.

Step 3 benefits from the way Apple's framework returns its results. The framework produces typed Swift values from `@Generable` annotations. As Anthropic put it, this means developers arrive at the Claude API call "with clean inputs instead of raw user text."

**What the package takes care of.** Once the request is made, Anthropic's package handles three things on the way back to the app's SwiftUI view: streaming, tool calls and structured responses. The developer supplies the package, the key and the typed inputs, and the package carries Claude's output to the view.